A business owner who wants Claude to work inside existing email, calendar, files, contracts, design, CRM, payments and accounting tools can get that from the Small Business plugin. No message is sent, nothing is posted and no payment is made until Claude has shown the finished result. The owner's starting input is a plain-English description of the job, after which Claude reads the relevant data and carries out the work. Pro, Max, Ultra, Team and Enterprise plans can add the plugin.